Testing a database backup of self-hosted Claude Managed Agents on Kubernetes requires the database name, the role, and a connection string usable from your own machine. That means stripping the password, which you type at a prompt, and changing certificate paths to local copies. The string comes from the server values file: read `migrate.database.url`, falling back to `database.url` when the former has no value.